Waiting room questions about the Zoom Meeting SDK usually concern enabling or disabling the waiting room, or its notifications and UI behavior, according to the Zoom plugin for Claude in Anthropic's knowledge-work-plugins repository. The plugin's reference distinguishes meeting settings, which belong to the host or account, from SDK client behavior. If the goal is "auto-admit" or "control admission", it says the developer likely needs the host controls, and sometimes the REST API, rather than just SDK UI changes.